Zero data retention (ZDR) for Claude Code changes where an organization can use Claude Science, the beta set of scientific research tools for Claude. With ZDR in place, Claude Science is unavailable in chat. Members can instead use it in Cowork on their own computers. Two configurations remove that option as well: having HIPAA compliance enabled, and using a customer-managed encryption key for only some workspaces. Cowork sessions are not covered by ZDR, so work done there with Claude Science falls outside it. When a customer-managed key covers the whole organization, additional steps and limits apply.